**Claude Opus 5 migration: what carries over and what to retest**

Claude Opus 5 performs well out of the box on prompts written for Claude Opus 4.8. Two kinds of tuning done for prior models deserve a second look. First, if defaults for effort (the parameter that sets how much the model thinks) were carried over, re-run an effort sweep on your own evals. Second, re-validate any vision workarounds placed in the prompt, because Claude Opus 5 might no longer need them.